**`container` and `tools` in an Excel-generating request**

`container` and `tools` are the two Claude Messages API parameters that together let an Agent Skill build an Excel file. `container` lists the Skill: type `anthropic`, `skill_id` `xlsx`, version `latest`. `tools` includes the code execution tool, which Skills require. With the Anthropic Python SDK:

```python
client = anthropic.Anthropic()
response = client.messages.create(
    model="claude-opus-5-6",
    max_tokens=4096,
    container={
        "skills": [{"type": "anthropic", "skill_id": "xlsx", "version": "latest"}]
    },
    messages=[{"role": "user", "content": "Make an Excel inventory tracker"}],
    tools=[{"type": "code_execution_20250825", "name": "code_execution"}],
)
```